**Worked example: limiting spend and tokens for a Claude agent**

A team runs a data cleanup agent and wants no single session to cost more than five dollars. The word "budget" appears in three Claude Platform features, and only one of them caps money.

A session budget is a hard spending limit in US dollars on one session, with spend measured at public list prices. In Managed Agents the amount is expressed in cents. For the team's five dollar cap, the correct amount is therefore "500". Entering "5" would set a limit of five cents.

A task budget counts tokens. It informs Claude of the tokens available for a full agentic loop, which lets Claude plan the work and wrap up before running out. The third budget, `budget_tokens`, belongs to extended thinking, the manual mode with a fixed thinking token budget on each request. Adaptive thinking differs in that Claude chooses, request by request, whether to think and how much. On models that allow it, up-front thinking can also be turned off.

Next, the team looks at repeated prompt content. Prompt caching comes in two forms: automatic caching uses one top-level `cache_control` field, and explicit cache breakpoints attach `cache_control` to individual content blocks. Wanting exact control over what is cached, the team picks explicit breakpoints.

Two questions remain for the product manager. If customers should cover the usage themselves, linked billing in the Messages API lets them pay through their own Claude organization. If a request should draw on the organization's Priority Tier capacity, service tiers are the relevant feature.